For a team on a Team or Enterprise plan that wants pull requests checked by multiple agents for correctness problems as well as security problems, with the whole codebase in view, the fitting Claude Code feature is Code Review. It occupies the "on pull request" stage of a layered security setup. Earlier in that setup, the security guidance plugin handles code as Claude writes it in a session.